**Running a skill that isn't in the `skills` list (Claude Agent SDK)**

You may want to trigger a particular Agent Skill yourself without adding it to the names Claude can choose from. The Claude Agent SDK allows this. Leave the skill out of the list in the `skills` option, and put a slash followed by the skill's name in the prompt. This user-invoked route, written `/<name>`, does not require the skill to be listed.

```python
# Python
import asyncio
from claude_agent_sdk import query, ClaudeAgentOptions


async def main():
    options = ClaudeAgentOptions(skills=["pdf", "docx"])
    async for message in query(prompt="/security-check", options=options):
        print(message)


asyncio.run(main())
```